A routine in Claude Tag that depends on a federated connection needs an identity token, and the token isn't guaranteed in every channel. In a channel with a Slack guest under **Channel only**, or in a Slack Connect channel shared with another company, a routine can be refused the token even when the connection's bundle is attached directly to the channel. Set up such a routine in a channel that has no guests and isn't shared, and attach the bundle directly to that channel.